**Timeline: from launch to unlinking in Personal Finance in Claude**

Personal Finance in Claude is Anthropic's feature for asking Claude about money held in connected bank and card accounts. The sequence below runs from the public announcement through one user's time with the feature.

**November 5, 2026.** Anthropic publishes "Introducing Personal Finance in Claude."

**That same week.** According to the announcement, the beta rollout starts. It covers the US and the Pro, Max, and Ultra plans.

**When the feature appears.** A user who sees Personal Finance in Claude's sidebar can open it. Anthropic's suggested start is small: connect one account and ask a single question, such as "How much could I save each month?" The Help Center holds the setup steps and describes how data is used and kept, and the Privacy Center has more privacy details.

**While chatting in the Personal Finance hub.** Anthropic says these conversations aren't used to train its models.

**While chatting elsewhere in Claude.** The hub's rule doesn't carry over. For anything shared with Claude outside the hub, the user's own privacy settings apply.

**Whenever the user chooses.** An account can be unlinked at any time. From then on, Claude can no longer see that account's data.